Message threads accept thirteen Claude 5-series models plus `claude-mythos-preview`. By family, they are Opus (`claude-opus-5`, `claude-opus-5-5`, `claude-opus-5-6`), Sonnet (`claude-sonnet-5`, `claude-sonnet-5-5`, `claude-sonnet-5-6`), Haiku (`claude-haiku-5-5`), Fable (`claude-fable-5`, `claude-fable-5-1`, `claude-fable-5-2`) and Mythos (`claude-mythos-5`, `claude-mythos-5-1`, `claude-mythos-5-2`). A message thread is a beta feature of the Claude Messages API in which the server keeps the conversation for a short time and later requests carry only new messages.